Before adding anything to her assistant, Yuki, a freelance translator, likes to see the full list of actions that it brings along. She has health test results with Elfcare and is thinking about asking Claude questions about them, so she checks exactly what would become available.

The Elfcare plugin for Claude, listed at claude.com/marketplace/plugins/elfcare, provides four tools:

```
get_image
get_marker_history
get_marker_info
get_results
```

Each of the four names begins with `get_`, and the listing states that access is read-only and requires the user's consent. Once Yuki connects her Elfcare account, she can ask Claude questions about her published health results, which include her doctor summary, biomarkers, imaging results, body composition data, and trends over time. The Elfcare listing shows no tools beyond get_image, get_marker_history, get_marker_info and get_results.